The old release's server, meaning the server of the release that your backup came from, is started alone after you swap a restored database into a self-hosted Claude Managed Agents deployment. Its sandboxes stay stopped for now, which gives you time to correct the restored records first. One version condition applies: when the old release is earlier than 0.16.0, its services and commands have earlier names, and you use those names from this step onward. In a restore that doesn't change releases, "old" simply means the release that you run.